The text editor tool needs updating if Messages API code for Claude Opus 4.1 uses an earlier version of it and is migrating to Claude Opus 5.6. That same migration path adds a stop reason to handle, `model_context_window_exceeded`. In Python, you read it from the response:

```python
response = client.messages.create(...)

if response.stop_reason == "model_context_window_exceeded":
    # Handle this stop reason
    pass
```

Both steps are specific to Claude Opus 4.1 as the starting model.